**Definition of done: Kubernetes side of removing a Claude Enterprise MCP tunnel**

Use these acceptance criteria for each Argo CD or `kubectl apply` (including Kustomize) install of a Claude Enterprise MCP tunnel. Such installs follow the Helm removal instructions where their tool has none. Commands use the name `mcp-tunnel`; substitute another install name if one was used.

**Stopping the stack**

1. On Argo CD, automated sync was off before the deployment was scaled down.
2. The stop commands ran without `helm uninstall` and without the `&&` preceding it.
3. After the pods disappeared, the install's Argo CD Application was deleted, or, for `kubectl apply`, the resources in its manifests were deleted from the cluster.

**Credentials, after the tunnel is archived**

4. Secret names came from `kubectl -n mcp-tunnel get secrets` and not from memory, since a name changes when a connect token or your own certificate authority (CA) is replaced. Candidates are `mcp-tunnel` (CA and server certificate that setup stored), `tunnel-connect` (connect token), `tunnel-setup` (setup token), `tunnel-ca` (your own CA) and `tunnel-tls` (your own server certificate).
5. The delete command below was edited to name every Secret found.

```bash
kubectl -n mcp-tunnel delete secret mcp-tunnel tunnel-connect
kubectl -n mcp-tunnel get pods,secrets
```

6. The listing shows nothing from this install. Renewal pods that stay on Argo CD are acceptable.

**Remnants**

7. No failed setup Job or its pods remain. If they do, this removes the Job and its objects:

```bash
kubectl delete job,sa,role,rolebinding,netpol -n mcp-tunnel \
  --field-selector metadata.name=mcp-tunnel-setup
```

8. With Argo CD, any object that stayed had its `argocd.argoproj.io/hook-finalizer` finalizer removed, with `kubectl edit` for example.